**`inferenceBedrockAwsDir` in SSH Code sessions**

`inferenceBedrockAwsDir`, the key naming the folder of AWS config and credentials files in Claude Desktop on 3P (third-party inference), carries over to Code sessions over SSH. Those sessions read the AWS files from the same folder under the user's home folder on the host. If the folder is not inside the home folder on the local computer, the sessions need a launcher. When `inferenceBedrockProfile` (the AWS profile name) is unset, the `default` profile is used, but never from `~/.aws`; that case requires a launcher as well.